A catering company's release script reports failures to a chat channel with the status number alone. After a rejected upload of the menu-costing plugin, the developer cannot tell what blocked it and has nothing useful to send to support.

The error body holds both answers. The Plugins API for Claude Enterprise organizations uses the standard Claude API error shape. When one status has several causes that need different handling, it adds `error.details.error_code`, plus `error.details.plugin_id` or `error.details.plugin_version_id` when the cause involves one:

```json
{
  "type": "error",
  "error": {
    "type": "invalid_request_error",
    "message": "...",
    "details": {
      "error_code": "plugin_name_taken",
      "plugin_id": "plugin_01Hq3vX8kZcN2mB7pR4tY9wL"
    }
  },
  "request_id": "req_018EeWyXxfu5pfWkrYcMdjWG"
}
```

Here the name is taken, and `plugin_id` identifies the plugin that holds it. The script should post the code, any ID, and `request_id`, which is the value to quote when contacting support. Not every error carries an `error_code`.